Only an account-wide exemption has been seen by Anthropic to pass **Test setup** for customer-owned storage on Amazon S3 (Enterprise Frontier Safeguards, in beta), although something narrower should be enough. Account-wide means every principal in Anthropic's AWS account, across each action and resource that your resource control policy's Deny statement covers. One condition line creates it:

```json
{
  "Sid": "EnforceOrgIdentities",
  "Effect": "Deny",
  "Principal": "*",
  "Action": ["sts:*", "s3:*", "kms:*"],
  "Resource": "*",
  "Condition": {
    "StringNotEqualsIfExists": {
      "aws:PrincipalOrgID": "o-exampleorgid",
      "aws:PrincipalAccount": "804820989669"
    },
    "BoolIfExists": { "aws:PrincipalIsAWSService": "false" }
  }
}
```

The added key is `aws:PrincipalAccount`. Where that key is already present with accounts, append `804820989669` to the existing list.